On an older build machine, Yuki moves her Claude Code session into another repository with `/cd` and finds that its hooks don't fire and its skills are missing. On her laptop, the same move brings everything in at once.

The version explains the gap. Before Claude Code v2.1.246, `/cd` didn't apply the new directory's settings, hooks, MCP servers, or skills until the session was resumed. Its trust prompt, shown for a directory not yet trusted, also didn't list what that directory's settings would activate.

On the old machine, Yuki gets the new repository's configuration by resuming the session. From v2.1.246 on, Claude Code applies the project configuration as soon as the session moves, and the trust prompt lists the allow rules, additional directories, hooks, and helper commands for review.